An Anthropic-managed key is the encryption key that a workspace uses under Enterprise Frontier Safeguards (EFS, in beta on Claude Platform on AWS) when you attach no key of your own. Relying on it is a valid way to run EFS. Storage has no equivalent choice, because EFS needs a bucket that belongs to you. The alternative, a customer-managed key, carries two consequences to weigh first: the attachment is permanent, and it turns off some features.